**I assumed a network quality level of 0 from Zoom's web Video SDK means a perfect connection, like zero problems. Is that right?**

No, the scale runs the other way. In the Zoom Video SDK for Web, the `network-quality-change` event reports quality in real time, and `payload.level` goes from 0 to 5 with 5 the best. A level of 0 is therefore the bottom of the scale. The payload also has a `type`, either 'uplink' or 'downlink', which tells you the direction being measured. The example in the Zoom plugin's reference (anthropics/knowledge-work-plugins) treats any level below 2 as poor and logs a warning:

```javascript
client.on('network-quality-change', (payload) => {
  // payload.type = 'uplink' or 'downlink'
  // payload.level = 0-5 (5 is best)

  if (payload.level < 2) {
    console.warn(`Poor ${payload.type} network quality: ${payload.level}`);
  }
});
```